**Q: Someone told me I can look through a customized plugin and accept it with a button, without unpacking anything myself. Is that true?**

Yes. According to the cowork-plugin-customizer skill in Anthropic's knowledge-work-plugins repository, Claude finishes by packaging the customized plugin and presenting the file to you with the `.plugin` extension, so that you can install it directly. The skill says that presenting a `.plugin` file shows you a rich preview. In that preview you can look through the plugin's files, and you accept the customization by pressing a button. The skill itself requires the Cowork desktop app environment.